**Q: I've differentiated by hand for years, one plan per group. Anthropic's skill gives me three lesson plans too, one for each level, yes?**

No, that format is ruled out. The social studies reference for the `k12-lesson-differentiation` skill applies eight rules to every differentiated lesson, and the first, R1 (output structure), calls for 1 cohesive teacher-facing differentiation plan plus 3 student-ready worksheets. The teacher plan covers all levels in a single document, and the worksheets contain student content only. Three hybrid per-level lesson plans, each mixing teacher notes with student material, are named as a specific failure mode that Claude should never produce.